**Can I customize the intro slide about the presenter in the pK-12 AI Fluency workshop deck, and will my changes stick?**

Yes. The deck in Claude Academy's "AI Fluency for pK-12: Train the Trainer" course has a slide titled "Meet your facilitator", and you can personalize it so that it introduces you to the teachers in the room. What you enter is saved in your browser. Since that is where the personalization is kept, it makes sense to fill in the slide using the browser you plan to present from. You'll find the deck, including this slide, in the lesson "Deck and facilitator guide".